Knowing participation by the defendant is the element that ties that party to a breach committed by the fiduciary, in one template of Anthropic's litigation-legal plugin. The other three items are a fiduciary duty that exists, the fiduciary's breach of it, and proximately caused damages. Together they make four baseline elements, always subject to the controlling jurisdiction's law, which the claim-chart skill lists under aiding and abetting breach of fiduciary duty.